**The five subpoena types in `/subpoena-triage`**

The `subpoena-triage` skill, part of the litigation-legal plugin in Anthropic's claude-for-legal repository, classifies a subpoena served on the company as one of five types. These are the civil third-party document subpoena, the third-party deposition subpoena, the party subpoena, the regulatory civil investigative demand (CID), and the grand jury subpoena. Each type carries different rules. The skill therefore tells Claude to confirm the specifics against the forum's applicable rule, which it researches in Step 0 before any analysis of the subpoena begins.